**Making Inspect Element appear in the Claude Office add-in on macOS**

To get an **Inspect Element** entry when right-clicking inside the Claude Office add-in's task pane on a Mac, quit the Office app first and then turn on its developer extras from the command line. Each app has its own identifier, so there is one line apiece:

```bash
defaults write com.microsoft.Excel OfficeWebAddinDeveloperExtras -bool true
defaults write com.microsoft.Powerpoint OfficeWebAddinDeveloperExtras -bool true
defaults write com.microsoft.Word OfficeWebAddinDeveloperExtras -bool true
```

In the debug command of Anthropic's `claude-for-msft-365-install` plugin, this step is called "Office developer extras" and is gate 1 of the three setup steps for Safari Web Inspector.